`urlPolicy`, in a TypeScript program that uses Claude's beta browser toolset, is a function that checks a `navigate` URL and throws `ToolError` to refuse it. It returns `void`. Here `isAllowed` is your own check and `MyBrowser` is your driver class:

```typescript
import {
  type BetaURLContext,
  ToolError
} from "@anthropic-ai/sdk/helpers/beta/toolsets";

function urlPolicy(ctx: BetaURLContext, url: string): void {
  if (!isAllowed(url)) {
    throw new ToolError(`blocked: ${url} is not on an allowed host`);
  }
}

const browser = new MyBrowser(backend, { urlPolicy });
```

With no policy set, the SDK checks no URL.